**Finding an external reference ID or onboarding time on a beta user profile (Go)**

On a beta user profile in Anthropic Go SDK 2.19.0, an external user's reference ID is at `external_user_details.reference_id`, and the onboarding field is `external_user_details.onboarded_at`. A third field to use is `programs`. These took over from older names that the 2026-12-07 release dropped: `external_id`, `external_user_onboarded_at`, and `trust_grants` together with its type.